**Datarails FinanceOS connector: read-only access**

The Datarails FinanceOS connector for Claude is read-only. Its marketplace listing states the limit directly: "it never creates, modifies, or deletes financial data in Datarails." The connector lets Claude query and analyze a company's consolidated financial data, such as actuals, budgets, forecasts and business metrics, while leaving the financial data stored in Datarails unchanged.